**`sra_geo_fetch.py download` in the nextflow-development skill**

The `download` subcommand of `scripts/sra_geo_fetch.py` belongs to the nextflow-development skill in Anthropic's bio-research plugin, which lives in the knowledge-work-plugins repository on GitHub. Given the ID of a study in NCBI GEO and an output directory, it retrieves that study's raw sequencing data as FASTQ files. The files come from ENA. According to the skill's GEO/SRA acquisition guide, ENA is faster than SRA for this download.

```bash
python scripts/sra_geo_fetch.py download <GEO_ID> -o <OUTPUT_DIR>
```